Two warnings accompany an otherwise strong Claude Platform cost lever. In some of Anthropic's tests, two of the measured cases raised cost, and Claude Fable 5.2 posted a lower score on one research benchmark. Against that stand reductions of up to 40% on typical workloads and up to 87% per solved coding-benchmark task, with no loss on SWE-bench Pro or Terminal-Bench 3 and a gain on most. The lever is upgrading to a newer Claude model, best tested on a team's own tasks before switching.